The claude.com changelog entry for `claude plugin eval` carries three labels. Its Feature is Plugins, its Surface is CLI (the command-line interface), and its Department is Engineering. The entry describes a command that runs a plugin's eval suite against Claude Code and returns scored, reproducible results as JSON and an HTML report.